A managing partner at a small investment advisory firm keeps hearing that AI models can help with spreadsheets and slide decks. Before she commits her team's time, she wants to see it in use and hear from people at large financial firms who already rely on it.

Anthropic's webinar "How to transform work with Claude for Excel and Claude for PowerPoint" addresses both wishes. It is available on demand, so she can watch whenever her schedule allows. It shows how Claude in Excel and PowerPoint is used, and customers from leading financial firms speak directly about their work.

Two speakers are featured. Endri Mani is Managing Director & Head of Commercial Innovation at RBC Capital Markets. Mikkel Krenchel is SVP and Co-Head of Generative AI Business Strategy and Transformation at D.E. Shaw. The webinar's page is at https://claude.com/resources/webinars/claude-in-excel-and-powerpoint.